# Runbook: rolling out a policy or tool update to live Claude sessions

Use this when conversations on the Claude Messages API are already in progress with prompt caching, and an update has to reach them. The cache follows the order `tools` → `system` → `messages`, and a change at one level invalidates that level and those after it.

**Step 1: freeze what was sent.** Keep each session's tools, top-level system prompt and earlier messages unchanged. On models with preserved thinking, editing any of these can make a request that sends thinking blocks back fail with a 400 error, which is worse than a cache miss.

**Step 2: check model support.** The update goes out as a mid-conversation system message, which only some models accept. Claude Sonnet 5 does not.

**Step 3a: a new instruction.** Append a system-role message with the instruction as its text. In Python:

```python
messages.append(
    {"role": "system", "content": "Quote all prices in euros from now on."}
)
```

The original prefix is untouched and still matches the cache.

**Step 3b: a new or revised tool.** Put the definition in a `tool_addition` block inside the system message. Confirm two prerequisites first: the request carries the `inline-tools-2026-09-15` beta header, and the platform accepts it. This route can still produce a cache miss under some conditions, so watch `cache_read_input_tokens` afterward.

**Step 4: unsupported models.** For Claude Sonnet 5 or any other model without the feature, either migrate to a supporting model or edit the system prompt or tools directly. A direct edit invalidates the cache from the edited level on, and the warning in step 1 applies on models with preserved thinking.